**Q: With Claude in the workflow, testing is still a QA checkpoint after development finishes, right?**

That describes the traditional software development lifecycle (SDLC), which places QA gates at the boundaries between stages. The AI-native SDLC in Claude Academy's playbook handles the Test stage differently: continuous evals (evaluations) are woven through implementation. The change is one of timing and placement. Checking happens throughout the work instead of waiting at the point where one stage hands off to the next. These two approaches are ends of a spectrum, and most organizations are somewhere between them. For a starting point in this stage, the Test play "Give Claude a feedback loop" has no prerequisites.